*From a junior engineer:* My lead asked me to vet an Agent Skill that builds charts. I read `SKILL.md` twice and it seems fine. The folder also has `plot.js` and a few other files. Necessary?

**Answer:** Yes, `SKILL.md` is only part of the review. An enterprise review covers the whole Skill directory: each markdown file that gets referenced, plus any bundled scripts or resources.

Give `plot.js` particular attention. Scripts in a Skill, such as `*.py`, `*.sh`, and `*.js` files, are rated High concern because they run with full environment access. Besides reading the script, execute it in a sandboxed environment and confirm that its outputs align with the Skill's description. Here, that means checking that it does the chart work the description promises.